The Rillet plugin for Claude, listed in the Claude marketplace, shows two tools whose names begin with neither `create_` nor `delete_`:

```
amend_a_contract
apply_vendor_credit
```

The first is for amending a contract, and the second is for applying a vendor credit. They sit at the top of the plugin's tool list, ahead of creation tools such as `create_a_contract` and deletion tools such as `delete_a_contract`.